An on-call engineer has to write up why a coding agent's container produces an empty log stream in AWS, and his lead wants a list of suspects before anyone changes settings.

For the riv2025-long-horizon-coding-agent-demo, an archived Anthropic repository built for AWS re:Invent 2025, LEARNINGS.md offers three possible causes of the empty CloudWatch logs, none of them confirmed. First, the container entrypoint might not wrap Python with `opentelemetry-instrument`, in which case automatic instrumentation of Python logging is never activated. Second, exporting logs may require the environment variable `OTEL_LOGS_EXPORTER=otlp`, which is not set by default. Third, the ADOT sidecar, the helper process beside the container, may forward only traces and metrics and not Python logs.

His write-up should present all three as hypotheses to test, because the notes list them as possibilities and do not say which one was responsible.